To charge back, apply quotas or route per account when starting on-demand runners in a Claude Code self-hosted environment, the `spawn-runner` hook uses `CLAUDE_RUNNER_ACCOUNT_ID`. The same account's email arrives in `CLAUDE_RUNNER_ACCOUNT_EMAIL`; treat it as personally identifiable information and keep it out of logs. Both can be empty. Mapping a work order back to the request that created the session relies on `CLAUDE_RUNNER_CORRELATION_ID`, empty for sessions created without one. The environment to join is identified by a `ccpool_...` value in `CLAUDE_RUNNER_POOL_ID`. Team and Enterprise plans have self-hosted environments in public beta.